Priya leads one of three client teams at a design agency. She wants a working tracker for her projects, a chance to test it before real work goes in, and a way to pass the setup to the other two teams.

The Fibery plugin for Claude, which connects Claude to a Fibery workspace, covers each step, according to its listing in the Claude marketplace. After Priya describes how her team works, Claude asks what it needs to know. It then sets up the databases, workflows, views and automations in Fibery, with sample data to try it on. If something is missing, such as a priority field or a board grouped by stage, she asks for it. Once she is happy with the result, she can save it as a recipe for the next team.